"Our whole company talks in Microsoft's messaging app. Is this thing only for the other one?" The question came from a program manager at a manufacturer who writes a status update every Friday and was looking at an AI helper for product work.

The helper is the product-management plugin in Anthropic's knowledge-work-plugins repository. Messaging tools fall under its `~~chat` placeholder, which stands for whatever chat tool the user connects. The plugin includes an MCP server for Slack, and it lists Microsoft Teams as another option. MCP servers are the connectors that link the plugin to outside tools.

Slack is the included choice, but it is not the only one. The plugin describes its workflows by category rather than by product, so any MCP server in the chat category works. The manager would connect one for Microsoft Teams.